**sql-queries: PostgreSQL JSON, arrays and strings**

The PostgreSQL reference in the sql-queries skill, part of Anthropic's Data Analyst plugin in anthropics/knowledge-work-plugins, shows three JSON access operators: `->>` returns text, `->` returns JSON, and `#>>` returns nested text from a path. It also gives three array operations, two ways to concatenate strings and one way to split them.

```sql
-- JSON access
data->>'key'  -- text
data->'nested'->'key'  -- json
data#>>'{path,to,key}'  -- nested text

-- Array operations
ARRAY_AGG(column)
ANY(array_column)
array_column @> ARRAY['value']

-- Strings
first_name || ' ' || last_name
CONCAT(first_name, ' ', last_name)
SPLIT_PART(str, delimiter, position)
```